**Session history and Move to Group... in the Claude Code VS Code extension**

The **Session history** button opens past conversations from a conversation's editor tab in the Claude Code VS Code extension. It is the control to use whether the New Look design setting (`claudeCode.newLook`) is on or off. With New Look off, the sessions list is the fallback if the button is missing.

**Move to Group...** adds a session to a group from the session's right-click menu when New Look is on. When New Look is off, that task uses **Add to group** or **New group from session** instead.